The LMTY Skills plugin has four uses according to its listing in the Claude marketplace. A user can research any company with it. It is also meant for tracking how the user's market and competitors are moving, for getting ready for competitive deals, and for seeing what people say about the user in public.